# Troubleshooting: adding an Azure Key Vault CMEK key in Claude

These entries cover customer-managed encryption keys (CMEK) held in Azure Key Vault, on Claude Platform and Claude Enterprise.

**Claude Platform: Encryption keys isn't on the Data retention page.** Choose **Organization** from the dropdown menu at the top of that Claude Console page. Keys are added there and attached to a workspace afterward. The Admin API can script the same work.

**Claude Platform: no Encryption key setting appears for the workspace.** In an organization with legacy zero data retention (Legacy ZDR), select the workspace and then **Standard data retention**, which makes **Encryption key** show up. Clicking **Save** leads to the data retention terms, where you click **Accept**.

**Verification fails.** One cause is a missing organization tag, since a key without it can't pass. The tag is `anthropic-org-<ORGANIZATION_UUID>=true`, built from your Anthropic organization ID in lowercase and without the `org_` prefix. A key you owned before setting up CMEK can be used provided it is a supported type and has the tag added.

**Claude Enterprise: no result appears right after Add.** The check on the **Data and privacy** page, under **Organization settings** in claude.ai, may run for as long as 30 seconds. It ends with one of two messages. **Encryption key configured.** means the key was added and protects data written from then on. **The encryption key couldn’t be added.** calls for finding the cause and trying again.